An infrastructure engineer named Marco has decided which header values to hide from Anthropic's request checks, and he is hunting for a settings screen or config file to enter them in.

In the self-hosted Agent Proxy, every redact or strip setting is an environment variable: `SELF_HOSTED_AGENT_PROXY_REDACT_HEADERS`, `SELF_HOSTED_AGENT_PROXY_REDACT_QUERY_KEYS` and `SELF_HOSTED_AGENT_PROXY_STRIP_HEADERS`. The order of work matters. Before redacting a value, Marco checks how that affects the rules in his Claude Tag bundles, because a rule that compares a redacted value sees `redacted-by-agent-proxy` instead of the real one. He then sets the variable where the proxy is defined, which is the systemd service file on a VM or the pod spec in Kubernetes, and restarts the proxy. His deployment runs in Kubernetes, so the pod spec's `env` gets:

```yaml
env:
  - name: SELF_HOSTED_AGENT_PROXY_REDACT_HEADERS
    value: "Cookie,X-Api-Key"
```